**Quick availability check: where does Claude's browser use tool run today, and is there anywhere it doesn't?**

The browser use tool (`browser_toolset_20260801`) has stable status on each of these platforms:

- Claude API
- Amazon Bedrock
- Amazon Bedrock (bedrock-runtime)
- Claude Platform on AWS
- Claude Models on Google Cloud (Anthropic managed)
- Claude Models on Google Cloud (Google managed)
- Microsoft Foundry

The exception is Claude Managed Agents, where the tool isn't currently available. On the platforms that do support it, your application still provides the browser and runs each call, because browser use is a client toolset.